Priya joined a logistics company whose code is spread over dozens of repositories. She does most of her work in Claude Code and wants to look things up across all of that code, follow definitions and read its history without switching tools for every question.

The Sourcegraph plugin, listed in the Claude plugin marketplace, is made for this. Its listing describes it in one line: "Use Sourcegraph MCP from Claude Code for code search, navigation, history, and Deep Search." MCP is the protocol through which the plugin connects Claude Code to Sourcegraph. The plugin's reach is not limited to the project Priya has open: it lets her search, navigate and understand code across all her repositories directly from Claude Code. Before using it, she sets the environment variables `SOURCEGRAPH_ENDPOINT` and `SOURCEGRAPH_ACCESS_TOKEN`.